A misread column could end up in a purchase order, so the owner is shown how their exported column names were mapped and can correct a bad guess first. Any headers their system generated are accepted. The expected stock fields are:

```
sku, name, on_hand, unit_cost, vendor, lead_time_days, on_order
```

Sales history, with a row for each sale or each item-day, maps to:

```
sku, date, units_sold
```

This is the CSV path of the inventory-planner skill in Anthropic's Small Business plugin, a fully supported first-class mode that takes the data as one file or two.